A newly provisioned Claude workspace that overrides nothing gives an automation script no group IDs in its default rate limits listing, since only overridden groups show up there. The script still needs a `rate_limit_id` to set a limit. Asking the workspace list endpoint of the Rate Limits API (Admin API) for inherited values as well returns the groups that can take limits, IDs included. In the Python SDK:

```python
rate_limits = client.organization.workspaces.rate_limits.list(
    "wrkspc_01JwQvzr7rXLA5AGx3HKfFUJ",
    include_inherited=True,
)
```

Over HTTP the parameter is `include_inherited=true`. The update that follows is not offered on Claude Platform on AWS.